**My parser chokes on the polite sentence Claude puts ahead of the XML. I assume stripping it afterward with a regex is my only option?**

There is a more direct fix on Claude models that accept prefilling, which means supplying the first part of the `Assistant` turn yourself. Put the beginning of your format there:

```xml Assistant (prefill)
<report>
    <summary>
```

Because the turn already opens with your tags, the friendly preamble is bypassed and your structure is enforced.

Check your model first. Claude 4.6 and later models and Claude Mythos Preview do not support prefilling. With those, give the format instructions in the system prompt, or use structured outputs (schema-conforming JSON) on models that support that feature.